**Preparing to use a framework under pressure**

Applying an analytical technique while being tested is easier for someone who already knows each step. During case interview practice, a learner can build that knowledge by continuing the conversation with Claude and picking one framework to study in depth. With a profitability tree, for instance, the learner asks Claude which calculations belong at every branch and which insights to look for at every level. Claude Academy lists this follow-up as diving deeper into certain frameworks.